A developer maintains an internal playground where colleagues pick any Claude model from a dropdown. She keeps a hand-edited table of which reasoning modes each model allows, and it goes stale whenever someone adds a model. The symptom is an occasional 400 error such as `adaptive thinking is not supported on this model`.

The Models API on Claude Platform can replace her table. For a given model, this field shows which thinking type values it accepts:

```text
capabilities.thinking.types
```

The thinking type is the value that a request sends as `thinking.type`. Her playground can read the field for the selected model and offer only the values found there. The same lookup works as a debugging step: when a request's thinking setting is rejected, the field tells her what that model takes.